**Q: While paging through results from an MCP server I get a cursor string. Is it a page number or an offset that I can parse and increment?**

The schema gives it no such format. In the Model Context Protocol (MCP) 2026-07-28 schema, `Cursor` is an opaque token used to represent a cursor for pagination, and its type is a plain string:

```ts
type Cursor = string;
```

"Opaque" means that the token's contents have no structure defined for you to read. It is not typed as a number, and nothing in the `Cursor` definition describes page numbers or offsets. Store the value as a string and treat it as a whole token rather than parsing it or doing arithmetic on it.